Does registering user credentials for Claude Managed Agents sessions qualify for zero data retention (ZDR)? In general it does not. One exception exists, and it has two conditions that go together: Managed Agents is self-hosted, and it falls under Legacy ZDR. The feature that this eligibility rule describes is vaults, the beta credential collections that sessions reference through `vault_ids`.